A construction-scheduling vendor built its planner on the Claude API with a fixed reasoning allowance per request. Now one customer wants it deployed through Microsoft's cloud, another through Google's, and a third through Amazon's. Does the allowance setting exist in all of those places?

The setting is extended thinking, which gives Claude a fixed thinking budget through `budget_tokens`. Besides the Claude API, it has stable status on these platforms:

- Microsoft Foundry
- Claude Models on Google Cloud (Anthropic managed)
- Claude Models on Google Cloud (Google managed)
- Amazon Bedrock
- Amazon Bedrock (bedrock-runtime)
- Claude Platform on AWS

All three customers are covered on the platform side. Extended thinking remains a deprecated setting for earlier models, though, supported on `claude-opus-4-6`, `claude-sonnet-4-6`, `claude-opus-4-5-20251101`, `claude-haiku-4-5-20251001` and `claude-mythos-preview`, and meant for cases where adaptive thinking isn't available.